**Auth headers for the `websearch` connector**

The bundled web search connector in Claude Desktop on 3P (a `managedMcpServers` entry with `server` set to `websearch`) needs an auth header for every `provider` except `custom`:

- Brave: `X-Subscription-Token`
- Exa: `x-api-key`
- Tavily: `Authorization` (Bearer …)

The API key is a credential, so it should not be stored in the static `headers` field. The `headersHelper` script, which writes the header as a JSON object to stdout, should print it instead. For Brave, the output looks like this:

```json
{ "X-Subscription-Token": "<api key>" }
```